**The Claude API accepts a request parameter that my version of the Rust crate has no builder method for. Since everything is strongly typed, I guess I'm stuck until the next release?**

You can send it today. The Anthropic Rust SDK, in beta, has `extra_field()` for parameters that it has no type for. Build your `MessageCreateParams` as usual, then call `extra_field()` on the result with the parameter's name and value:

```rust
let params = params.extra_field("new_parameter", true);
let message = client.messages().create(params).await?;
```

`"new_parameter"` is a placeholder, so replace it with the real parameter name and supply the value you need. The request still goes through the regular `client.messages().create()` method.